An "Access blocked" page from Google can appear when a Claude Desktop on 3P user signs in to Claude Models on Google Cloud (Anthropic managed), the Claude API that Anthropic operates and bills through Google Cloud. The page points to the OAuth client behind in-app Google sign-in, the method where users click **Sign in with Google Cloud** and finish in their browser. Three checks apply: the OAuth client ID is right, the client's user type includes this particular user, and the organization's Google administrator has allowed the OAuth client.